**How do I match a Claude tool span back to the tool request I logged in my app?**

Join on `gen_ai.tool.call.id`, an attribute of the OpenTelemetry tool spans (`anthropic.tool_use`, `anthropic.mcp_tool_use`, `anthropic.custom_tool_use`) from the Claude API and the Anthropic SDK. What it points to depends on the product.

With the Messages API, the value is the `id` of the block in which the model asked to use the tool. That block is a `tool_use`, `server_tool_use` or `mcp_tool_use` block.

With Managed Agents, the value is an event ID: the ID of the `agent.tool_use`, `agent.mcp_tool_use` or `agent.custom_tool_use` event in which the agent asked to use the tool. Log block IDs for Messages API traffic and event IDs for Managed Agents sessions.